A wrong fact saved in CLAUDE.md, the config file of Anthropic's ai-governance-legal plugin (claude-for-legal repository), carries into all later output. For that reason, checkable details supplied by the user get a sanity check first: thresholds, deadlines, jurisdictions, case names, statute numbers, rule citations and registration numbers. A mismatch is surfaced with wording such as "You said the threshold is X; my understanding is Y — can you confirm which goes in the profile?" plus the tag `[premise flagged — verify]`. The `cold-start-interview` skill gives Claude this instruction.